A grocery delivery company already has in-house ranking code that matches a shopper's request to the most relevant of its 400 backend functions. The developer adding an assistant on `claude-sonnet-5-6` wants functions loaded on demand and asks whether that ranking code has to be thrown away.

Claude Platform leaves both routes open. The tool search tool runs as a server-side tool, meaning that the Claude API performs the search over the tool definitions in the request. Developers can also implement their own custom client-side tool search, which suits a team that wants its own code to do the matching.

For the server-side route, available on Claude 4.5 and later models, the developer adds `tool_search_tool_regex_20251119` (regex patterns) or `tool_search_tool_bm25_20251119` (natural language queries) to `tools` and sets `defer_loading: true` on the functions to be discovered.